Claude Desktop on third-party (3P) sends prompts, responses, files, and tool outputs only to the inference endpoint that the organization has configured, and it stores them only on the local machine. What happens to that content at the endpoint depends on the provider. SSH remote sessions are an exception: when they are enabled, Claude Code runs those sessions on a remote host, and that host also receives the content, sends it to the endpoint, and stores it.